Short jobs match the forecast at an embroidery workshop, where Claude drives the desktop software that lays out stitch designs. Long jobs overshoot badly. The forecast included only the fixed cost of declaring the tools.

The workshop's agent uses the computer use tool, which follows standard tool use pricing and keeps consuming tokens as it works. Screenshot and zoom images returned in tool results are billed as image input. Tool execution results returned to Claude use tokens as well. A job with more screenshots and more results therefore costs more than the definition overhead suggests.

The agent also runs shell commands with the bash tool and edits design notes with the text editor tool. Those tools have their own token costs when used alongside computer use. The forecast needs lines for images, for tool results and for each companion tool.